Whether a company's conversations and content are used to train Claude is a question Anthropic answered on September 10, 2024. Anthropic stated that it does not train Claude on those conversations or that content, and that customer data is protected. The commitment was addressed to organizations sharing their internal knowledge with Claude, and it appeared in the announcement of the Claude Enterprise plan.